**Q: `tau2 run` crashes every time in `voice.utils.audio_preprocessing`. Python 3.13. Why?**

You are missing a package. The tau2-bench reference in the eval-audit-and-sweep skill, from the Picking the Right Model workshop in anthropics/cwc-workshops, warns that Python 3.13 needs `audioop-lts` in addition to the normal tau2-bench install. Without it, every `tau2 run` crashes in `voice.utils.audio_preprocessing`. Install it in the same virtual environment:

```bash
pip install audioop-lts
```

The same reference flags a second gap that appears later. The plotter that charts the sweep results needs `matplotlib`, which is not among tau2's dependencies, so it has to be installed separately:

```bash
pip install matplotlib
```